To build and publish pages that live inside a Workiom workspace and work with its lists, the Claude marketplace offers a dedicated plugin. The pages it produces are called vibe apps: each is self-contained, and each both reads from and writes to the workspace's lists through the viewer's own session. That plugin carries the name Workiom, and its listing appears at claude.com/marketplace/plugins/workiom.